At a corporate training company, Samir has two features on the roadmap. Learners should join live sessions without leaving the course website, and something automated should record each session.

The Zoom Plugin for Claude splits that work between its two build entry skills. The in-site sessions belong to `skills/build-zoom-meeting-app/SKILL.md`, which implements an embedded or managed meeting app. The automated recording belongs to `skills/build-zoom-bot/SKILL.md`, which implements a meeting bot or recorder. In the plugin's README, both appear as slash workflows:

```
/build-zoom-meeting-app
/build-zoom-bot
```

The README also says `/build-zoom-bot` covers real-time meeting processors. Samir will find both skills in the `partner-built/zoom-plugin` directory of the anthropics/knowledge-work-plugins repository, and his choice between them depends on whether the feature is a meeting experience or a bot.